**How clients reach a self-hosted agent**

A client that wants to talk to an agent running in your container connects to a port the container exposes, using either HTTP or WebSocket. The code answering on that port is your application. It receives the request and invokes the Claude Agent SDK from inside the container. Clients cannot connect to the agent process directly, because the `claude` CLI subprocess that the SDK launches for each session has no network listener of its own.